# Forum answer: "My C# agent uses async tools. What does the thread helper resend?"

**Question.** I'm using the C# SDK with the thread helper for message threads, the Claude API beta. One of my tools is async and first reports a `tool_result` with `status: "running"`. When something fails, what do I have to resend, and can I skip threads for the tool runner?

**Answer.** It depends on how the request failed.

If a continue request returns `thread_not_found`, `thread_already_continued` or `thread_continue_in_flight`, you resend nothing. The helper replays once, meaning it sends the full conversation in a new create request. Your `status: "running"` block goes out as you originally sent it, and so does a later block for that call.

If your call to the helper fails before a response starts, for example with an API error, the helper drops the messages you passed to that call. A tool result that was in that call has to be sent again by your code. The helper also takes back a call's messages after `stop_reason: "refusal"`, and there you should send a rephrased message.

Two thread errors reach your code: `thread_fingerprint_mismatch` and `thread_unsupported_request`. For the second, you can have the helper carry on without the `thread` parameter. Create it with `UnsupportedRequestBehavior` set to `ContinueUnthreaded`. Python calls these `unsupported_request_behavior` and `continue_unthreaded`. A tool runner that creates its own thread already uses that value by default.

On your last point, the beta tool runner uses a thread unless you turn that off at creation. In C# the opt-out is:

```csharp
ToolRunner(parameters, tools, thread: false)
```

Go's equivalent is `BetaToolRunnerParams{DisableThread: true}`. To run tools on a helper you already have, use `thread.ToolRunner(tools)`.